**Q: Our LLM gateway exposes models under its own alias, and Claude Code compacts my conversations earlier than I expect. Why, and what are my options?**

When Claude Code doesn't recognize a model ID, such as a gateway alias, it assumes a context window for that ID and compacts at that assumed window. You have two environment variables to choose from.

`CLAUDE_CODE_DISABLE_UNKNOWN_MODEL_WINDOW_ENFORCEMENT`, set to `1`, skips proactive auto-compaction for unrecognized model IDs. It requires Claude Code v2.1.223 or later.

```bash
export CLAUDE_CODE_DISABLE_UNKNOWN_MODEL_WINDOW_ENFORCEMENT=1
claude
```

The alternative is `CLAUDE_CODE_MAX_CONTEXT_TOKENS`, which can correct the window that Claude Code assumes for the ID instead of skipping the compaction.